AI Fluency for Scientists, a beta course on Claude Academy, lists three abilities that learners should have by the end. The first is getting help with the analysis of sensitive data without sharing that data. The second is asking for answers that can be checked, with the code, assumptions and sources shown. The third is handing off a whole workflow and testing whether the result can be trusted.